The Claude API can be updated to return an enum value that an older client has never seen. A client whose types list a fixed set of values could fail with a runtime exception in that case. This forward-compatibility risk explains a design choice in the Anthropic Java SDK: types like `Model` are open classes, and the SDK does not define them with Java's plain `enum` construct.